A real estate assistant writes long neighborhood reports with the help of server tools. Occasionally a request is refused when the tools have finished and most of the report is written. The developer's handler throws away that output and starts over on another Claude model, which means paying for the whole answer there.

With fallback credit, the Claude Platform beta (header `fallback-credit-2026-07-01`) for retrying a refused request on another model without paying to cache the conversation twice, continuing is the cheaper path when it is possible. To continue, the retry sends back the partial response, meaning the output produced before the refusal. The fallback model then writes only the rest of the answer, and server tools that already finished aren't billed again.

The partial response does have a cost: it is billed as normal input on the retry. The credit also doesn't refund the tools' original run.